A developer estimating the cost of a very long Claude prompt sent with `speed: "fast"` might ask whether crossing 200k input tokens changes how the premium works. It does not, since the multiplier on standard rates covers the entire context window. If prompt caching or data residency is involved, their multipliers are applied over the resulting prices. The base for that calculation is the model's fast mode price.